Commands that no auto mode safety check is able to judge used to be refused during planning in VS Code and the desktop app's Code tab. Since Claude Code 2.1.332, such a command produces a request for approval, provided the plan was entered from Manual or Accept edits. The feature this affects is Claude Code's plan mode.